In a physics-lab tutoring app, stored replies include Claude's thinking blocks as well as the visible answer. After the first half of a session is summarized, the developer wonders whether to strip the remaining replies down to plain text, and where the student's next question goes.

Keep-tail compaction, a beta Claude Platform technique using the header `compact-2026-09-04`, resends the kept turns without edits. They go out exactly as they stand in the history, thinking blocks included. The next request's messages have this order:

1. The compaction block returned by the Claude API, which holds the summary.
2. The kept turns, unchanged.
3. The new `user` message.

One caution applies when thinking blocks are sent back on a model with preserved thinking: that thinking stays valid only while the conditions for kept thinking hold, and one of them limits where the cut can fall.